# Code review: a Claude Approvals rule that is looser than intended

A teammate proposed these two rules for `.claude/approvals.yml`, the policy file that tells Claude Approvals who has to approve a pull request. An override swaps in another verdict while its `if` is true.

```yaml
  - purpose: "Docs take one approval."
    paths: ["docs/**"]
    verdict: { claude: approves, seats: [{ count: 1, from: everyone }] }
  - purpose: "Source takes two people, or one for Claude's work."
    paths: ["src/**"]
    verdict: { claude: comments, seats: 2 }
    override:
      - { if: "ALL pr/authors = [bot:claude, 'ana-acme']", verdict: { seats: 1 } }
```

**Comment 1, on `from: everyone`.** `everyone` combines `humans` and `bots`, and `bots` covers all bots and GitHub Apps, among them Claude's apps and `github-actions`. When a set's `from` includes Claude and all applicable verdicts say `approves`, Approvals can count Claude toward the set, and the **Claude Approvals** check can pass with no human review. The same holds for `bots` and `bot:claude`. If a person is wanted, start from `humans`. That item leaves out the `claude` account used for cloud session commits, but it still includes authors and machine users, meaning user accounts that a script or an agent drives.

**Comment 2, on `bot:claude`.** In a condition on `pr/authors`, this item can match Claude's apps, and on github.com also commits that a cloud session made and signed. Approvals has no way to tell whose session produced a commit. Any account with write access can have a cloud session commit code of its choice, and that commit can match.

**Comment 3, on `'ana-acme'`.** Listing her is necessary if she opens the pull requests, because `ALL` needs every other account in `pr/authors` to be on the list. The side effect is that pull requests she writes without Claude match too and need only one seat.